**A returning customer signed up again and can't link**

*Hi! Someone who linked last month made a fresh account in our product, so we sent a new user profile. Now we get `user_profile_already_linked`, description starting `This organization already has an active connection`. Do they have to start over?*

Probably not. In Claude Platform OAuth linked billing (beta), that wording means their Claude organization is connected through another of your profiles. Open platform.claude.com/customers/user-profiles and look for a profile of this customer marked **Linked**. Anthropic doesn't show which organization it's linked to, so confirm with the customer that it's theirs. Then choose:

- Bill the customer through the linked profile.
- Unlink that profile, and send the customer to approve again using the profile that was refused.